The Code Review Plugin, which runs multiple agents to review pull requests, is described in its README as included in the Claude Code repository. The same README, found at `plugins/code-review` in Anthropic's claude-plugins-official GitHub repository, states that the plugin's `/code-review` command is automatically available when using Claude Code.